**Building an autocomplete-style feature where users notice every delay. Which Claude model should I look at first?**

Start with Claude Haiku 5.5, which carries the comparative latency rating Fastest. Claude Sonnet 5.6 comes next at Fast. Claude Opus 5.6 and Claude Fable 5.2 share the rating Moderate, so by this measure they sit behind the other two.

Treat these labels as a ranking within the current Claude lineup, not as timings. The latency you actually see depends on three things: how long the prompt is, how long the output is, and the thinking effort in use. The same model can therefore respond at different speeds on different requests, and measuring with prompts typical of your feature will tell you more than the rating alone.